**Design note: keeping our team's Claude model choice current**

**Premise.** The Claude model we select fixes the knowledge, reasoning and judgment available for a task. Good context and steering help, but they do not change a model's overall knowledge base or capabilities. We therefore treat model choice as something to test and revisit.

**Moving away from Opus.** Anyone whose work Opus handles easily may find Sonnet a great fit too. Anyone whose hardest projects still fall short on Opus after raising effort, the setting that signals how hard the model should work, should give the same task to Fable and compare the two results.

**Test method.** Each person keeps two recent tasks, one bounded and one long with many steps, and runs both on Opus and on Sonnet. The definition of a good result is settled beforehand. Both models receive an identical prompt and identical files in a new chat at default effort. The person keeps going until the output is usable and records how many follow-up turns or retries were needed. With about the same number of turns, the usual model stays. A model that took fewer turns or found something that matters gets that kind of work.

**When a new Claude model is released.** This includes a newer version of a model we already use. Three checks follow:

1. Retry the more ambitious tasks that hit a ceiling in the past.
2. Spend a few minutes running go-to tasks across models.
3. See whether the more capable model reaches the same results at a lower effort level, which might make those tasks cheaper.

Each new model brings its own strengths, so the list of tasks worth giving Claude shifts with every release.